Subscriptions, capital call funding and redemptions for a client's alternative investments are handled in the advisor's normal workflow on their alts platform, with CAIS and iCapital given as examples. Claude starts none of them when it prepares a pre-meeting brief on those holdings, even though the brief reports on this kind of activity. The boundary is set by the "No transactions" rule in alts-brief, a skill that Anthropic ships in its Claude for Financial Advisors plugin.